Quotation marks surround the version when a custom skill is attached to an agent in the Claude Managed Agents beta, as in `{"type": "custom", "skill_id": "skill_abc123", "version": "1"}`. An Anthropic skill is referenced in a similar way, with `{"type": "anthropic", "skill_id": "xlsx"}` as an example. What the two have in common is the pair of keys `type` and `skill_id`. Objects of either kind go into the top-level `skills` array of the CreateAgent request.